The docx-js.md tutorial in Anthropic's Resume Generator demo gives styling principles for Word documents generated with the `docx` library. It advises establishing visual hierarchy through font sizes, with titles larger than headers and headers larger than body text. It also calls for `before` and `after` paragraph spacing and for consistent margins. Colors are to be used sparingly, defaulting to black (000000) and shades of gray for titles and headings.